**Q: If I understand the cowork-plugin-customizer skill correctly, the tool that shows Connect buttons wants directory UUIDs rather than server URLs. Right?**

Yes. The tool is `suggest_connectors`, described in the cowork-plugin-customizer skill of the cowork-plugin-management plugin in Anthropic's anthropics/knowledge-work-plugins repository. Its input is an array of UUIDs under `directoryUuids`:

```json
{ "directoryUuids": ["uuid1", "uuid2"] }
```

Those values come from the `directoryUuid` field in the results of `search_mcp_registry`, the companion tool that searches the MCP directory. The output of `suggest_connectors` is rendered UI with a Connect button for each MCP, so the user can install or connect it.